# Hooks in practice: the structure of the security-guidance plugin

Hooks are Claude Code's mechanism for running your own code at specific points in Claude's loop. The security-guidance plugin, which reviews Claude's code changes for vulnerabilities, is made of hooks and nothing else, so following one session shows how it works.

When a session opens, a `SessionStart` hook bootstraps the plugin's Python environment. Sending a prompt triggers `UserPromptSubmit`, which records a baseline of the working tree. As Claude changes files, a `PostToolUse` hook on `Edit`, `Write` and `NotebookEdit` runs the per-edit pattern match, a deterministic check with no model involved.

At the end of the turn, the `Stop` hook compares the working tree with that baseline and runs the end-of-turn review in the background. A second `PostToolUse` hook watches `Bash`, filtered to `git commit` and `git push`, and launches the commit and push review, also in the background. Commits from your own shell are not reviewed, and both diff-based reviews skip outside a git repository.

The hook layout explains the volume of model calls. A turn that changes files produces roughly one review call, and a commit produces one deeper review, each within the plugin's caps (three end-of-turn reviews in a row, and 20 commit and push reviews per rolling hour). Being agentic, the commit review can take several model turns.

Both reviews default to a Claude Opus model. To change the model behind the `Stop` review, set `SECURITY_REVIEW_MODEL`; for the commit review, set `SG_AGENTIC_MODEL`.

Authors of their own hooks can study the plugin's code under `plugins/security-guidance` in the `anthropics/claude-plugins-official` GitHub repository. It demonstrates making a separate model call from a hook and returning the result to the session.